Sending the same Claude API request two times in a row, without changing a single byte between the sends, is how to test prompt caching when no usage history exists. The request chosen should be typical of what the project really sends, and one such request is enough. This send-twice procedure is the core of a cache probe, the scratch script used to check caching.